**Q: Before we migrate from Anthropic-hosted to Azure-hosted Microsoft Foundry, what would we lose for on-demand compaction? We use Fable 5.1 and Sonnet 4.6.**

Both of your models. On-demand compaction, the beta Messages API feature that summarizes a conversation when your request includes the `compaction` parameter, covers fewer models on Microsoft Foundry (hosted on Azure) than on Microsoft Foundry (hosted on Anthropic). Azure hosting supports it on no Claude Fable model and no Claude Mythos model. It also leaves out Claude Opus 5.6, Claude Opus 4.7, Claude Opus 4.6, and Claude Sonnet 4.6, all of which the Anthropic-hosted offering supports.

To keep the feature after migrating, move to one of the Azure-hosted options: Claude Opus 5.5, Claude Opus 5, Claude Opus 4.8, Claude Sonnet 5.6, Claude Sonnet 5.5, Claude Sonnet 5, or Claude Haiku 5.5.